Dispatchers at a round-the-clock towing service rely on an assistant that reaches an internal MCP server, so there is no quiet hour for maintenance. The infrastructure team is replacing its in-house signing authority and had sketched a brief outage for the swap.

MCP tunnels on Claude Platform (research preview) make the outage unnecessary. A tunnel can hold up to two active CA certificates at a time, which allows zero-downtime rotation: the new CA is registered while the old one is still active. The upload goes to the Tunnels API:

```
POST /v1/tunnels/{tunnel_id}/certificates
Authorization: Bearer <token>
anthropic-version: 2026-10-21
anthropic-beta: mcp-tunnels-2026-06-22
```

The token comes from Workload Identity Federation with the `workspace:manage_tunnels` scope. Each upload is a single PEM-encoded certificate of up to 8 kB. Two is the ceiling for active CAs, so the rotation plan cannot involve a third at the same time.